**Design note: what a self-hosted worker holds, and what tools must not reach**

In Claude Managed Agents (beta), a self-hosted worker is the process that claims items from an environment's work queue and serves sessions from a sandbox that you operate. Which credential it holds depends on how you access Managed Agents, and that choice shapes the rest of the design.

| Access path | Worker credential | Unit to separate for untrusted code |
|---|---|---|
| No cloud platform | Environment service key (`ANTHROPIC_ENVIRONMENT_KEY`), scoped to one environment's work queue | Consider a workspace and an environment per trust boundary |
| Claude Models on Google Cloud (Anthropic managed) | The platform's credentials, in place of the key | A Google Cloud project per untrusted workload |

The Google Cloud row names projects because workspaces within one project don't restrict the worker: its IAM role spans them all.

With the environment service key, revocation works as a quick cutoff. Each request is validated against revocation, so a revoked key fails the next time the worker calls.

Any cloud platform replaces that key with its own credentials, which brings a placement rule that holds on all of them. Tool calls must run somewhere that has no access to the worker's cloud credentials and no access to the cloud metadata server.

Custom tools have a placement rule of the same kind. A permission policy settles whether the model's call to a tool runs, and Anthropic can't apply it to code executing on the worker's host, such as the agent's `bash` commands. When a custom tool needs the `always_ask` or `auto` policy, serve it from a process that is out of the sandbox's reach.